`tokio::spawn` has one job in a Rust event loop for Claude Managed Agents (beta): it takes slow work off the loop so that reading continues. Slow custom tools, which your own code runs, go there, and so do slow approvals of tool calls. For code that blocks, use `spawn_blocking` instead. With the slow step moved out, the loop returns to reading the session's stream.

```rust
while let Some(event) = stream.try_next().await? {
    // slow tool or approval: tokio::spawn (spawn_blocking if it blocks)
}
```